**Q: Four labels are too coarse for the teardown I'm doing. Does the competitive-brief skill have a finer scoring scale?**

It does. For deep-dive feature comparisons, the competitive-brief skill in Anthropic's product-management plugin offers a detailed rating scale that runs from 0 to 5:

- 5: Best-in-class. It defines the standard others aspire to.
- 4: Strong. It is fully-featured and well-executed.
- 3: Adequate. It meets basic needs without differentiation.
- 2: Limited. It exists but has significant gaps.
- 1: Minimal. It is barely functional or in early beta.
- 0: Absent. It is not available.

The skill still recommends its simple scale of Strong, Adequate, Weak and Absent for most cases, and it intends this six-level scale for deep dives.